Expect a delay, typically no more than 10 minutes but sometimes longer, when a workspace that had no bucket begins using your own Amazon S3 bucket for Enterprise Frontier Safeguards (beta). The wait is normal even after a successful setup. On Claude Platform, calls to the Messages API in that workspace may fail with a 503 during this period, and the right response is to retry after a minute. These errors carry the code `storage_not_ready`.